**Q: I gave my federation rule the `workspace:manage_tunnels` scope, so it can manage MCP tunnels in any workspace in our org. Correct?**

The scope is required, but it is not sufficient for every workspace. The Tunnels API authorizes requests against the workspace memberships of the federation rule's service account. If your MCP tunnel sits in a workspace other than the organization's default, you must also add that service account to the workspace.

In a Helm install with programmatic access, handle this while setting up Workload Identity Federation. Once the service account is a member, set `api.wif.workspaceId` in `values.yaml` to the workspace's `wrkspc_...` ID. MCP tunnels on Claude Platform are in research preview and require requesting access.